**Q: I suspect one of my Claude Code settings files is broken. Is there anything built in that can spot it?**

Run `/doctor` inside Claude Code. Version 1.0.51 (July 11, 2025) gave the command the ability to help you identify and fix invalid settings files, which matches your situation.

`/doctor` was extended again in version 1.0.68 (August 4, 2025), which enhanced it with CLAUDE.md and MCP tool context for self-serve debugging. On a build from 1.0.51 up to but not including 1.0.68, you had the settings file help without that added context. To see which applies to your installation, run `claude --version` and compare the result with those two numbers.